**If I check a name with the Domain for Anything plugin and it's available, Claude can buy it for me on the spot, right?**

No, nothing is bought in the chat. With Domain for Anything by WeInc, you can ask Claude "is this domain free?" about a name that interests you, and you can ask "is my domain working?" about one you have. The plugin includes tools named `is_this_domain_free` and `is_my_domain_working`. Purchasing falls outside the conversation, and WeInc lists this among the reasons that it calls the plugin "safe by design". The plugin's main job is pointing a domain you already own at a page you use.